**Google's data retention and data sharing settings under EFS**

Google's data retention and data sharing settings must both be off for Claude models in every project that a platform linked for Enterprise Frontier Safeguards (EFS, in beta) on Google Cloud. Check them before turning EFS on. Otherwise, Anthropic can retain that project's requests outside the platform's bucket. New projects need no change, because both settings start off. If you use the Cyber Verification Program, ask your Anthropic account team before you change either one.